The Claude Platform 101 quiz closes the Claude Academy course of the same name. It is the only quiz in the course, labeled "Quiz 1 of 1", and it takes about 3 minutes. The lesson before it is "Building with Claude Code", the last lesson of the course, and a completion badge comes after it.